**The summary in my compaction block is plain text, so I'd like to tidy the wording and trim a few lines before sending it back to Claude. That's fine, isn't it?**

It isn't. In server-side compaction, the Claude API beta feature (header `compact-2026-09-04`) that replaces older messages with a summary, the compaction block includes a signature. The API rejects a block that you changed, so it has to go back exactly as it came.

In Python, take the content of the summary response, called `summary` here, and place it directly in the assistant message:

```python
history = [
    {"role": "assistant", "content": summary.content},  # the block, as it came
    {"role": "user", "content": "Keep going with the task."},
]
```